A Git host that resolves to a private address needs more than a place on the allowlist, because a self-hosted Claude Managed Agents server otherwise connects just to a hostname's public addresses. Such a host appears in `git.allowed_hostnames` and is then named a second time, with any port left off, in the YAML settings file. The key for that second listing is `git.private_hostnames`, which can be set only in the file.